**Claude model cards and agentic search scores**

The Claude model cards, one per model, list published agentic-search scores on benchmarks such as DeepSearchQA and BrowseComp. They also document the configuration that each published benchmark number was produced with. This makes them the reference for anyone running the Claude Cookbook agentic search harness on the Messages API: a card supplies both the score to compare against and settings such as the effort tier and compaction trigger used for BrowseComp.